**Q: New here. Claude Code feature lists keep separating "Claude subscription" from "Anthropic Console". Which one am I, and does Console always mean an API key?**

These are two ways of authenticating Claude Code. You fall under Claude subscription when you sign in with a claude.ai account on one of five plans: Pro, Max, Ultra, Team, or Enterprise.

You fall under Anthropic Console when you authenticate with an Anthropic API key. A key isn't the only route, though: signing in to a Console account without an API key also counts as Anthropic Console.

The distinction affects what you can use. Features such as cloud sessions, Remote Control, and voice dictation require the claude.ai sign-in and can't be reached with an Anthropic Console API key.